Marisol runs business development for a small engineering consultancy. Her team already works with an AI agent, and she wants that agent to look up business contacts, fill in missing details about them, and hand the results back as a file she can open in a spreadsheet. She asks a colleague whether anything in the Claude marketplace covers all three jobs.

Her colleague points her to FullEnrich, a plugin listed in the Claude marketplace. It provides FullEnrich MCP search, enrichment, and CSV/JSON export for AI agents. Each of her needs maps to one of those parts: search handles the lookup, enrichment fills in the details, and export produces a CSV file for her spreadsheet, with JSON as the other format. The listing is at https://claude.com/marketplace/plugins/fullenrich.